**A `400` when deleting a plugin that comes from a repository**

If a delete returns `400` for a plugin whose marketplace is synchronized from Git, the Claude Enterprise Plugins API is not the place to remove it. Either drop the plugin from the repository or remove the whole marketplace in claude.ai. The API delete does reach any plugin in a `manual` marketplace, whoever owns it and whether or not the owning member still belongs to the organization. It clears an organization-owned plugin's installation settings, or withdraws a member-owned plugin's shares and removes it for the owner. The endpoint is `DELETE /v1/organizations/plugins/{plugin_id}`.